Someone filling in the Console's deployment form for a self-hosted environment in Claude Managed Agents (beta) will find no option for memory stores. That absence is a limit of the form and not of the platform. A scheduled deployment (an agent on a recurring cron schedule) can have memory stores on a self-hosted environment, as long as an SDK worker is in use. The way to add them is an API or SDK call that attaches `memory_store` resources.